**Q: I'm new to pptxgenjs. How does Anthropic's pptx skill want colors and fonts set up, and why is my chart text in Arial?**

The pptx skill in anthropics/skills begins a structured deck (one built on a theme, layouts, placeholders and sections) with a theme object of this shape, with colors in hex:

```js
const THEME = { name, headFontFace, bodyFontFace, colors: { dk1, lt1, dk2, lt2, accent1 … accent6, hlink, folHlink } }
```

`pres.theme` accepts the two fonts and nothing else. After that you name no font, since titles get the heading font and other text gets the body font. Chart text is the exception, because pptxgenjs hard-codes it as Arial. Give the chart's `*FontFace` options the value `"+mn-lt"`, which stands for the theme's body font. The value `"+mj-lt"` stands for the heading font.